**Managing images and videos from a Claude conversation**

Someone who wants to upload, organize, transform or optimize images and videos while staying in a chat with Claude can do so with a plugin from the marketplace on claude.com. Requests are made in ordinary conversational language, and the media work is carried out on Cloudinary's media management platform. The plugin that makes this connection is named Cloudinary, after the platform it brings into Claude.